**Q: I'm fairly new to this codebase and was asked to move it to `anthropic` 1.x. I see `parse(stream=...)`, some raw bytes passed as `body=`, and an `isinstance` check on `Stream`. Are those fine?**

All three break on the `anthropic` Python SDK 1.x and need edits.

Calls that use `parse(stream=)` should switch to `messages.stream()`. Where `bytes` are passed through `body=`, pass them through `content=` instead. The `isinstance` checks against `Stream` must be retargeted, so review each one and don't carry it over unchanged.

After editing, search again for these patterns, confirm that `python -m compileall -q` passes on the code you upgraded, and run the project's type checker if it has one. Nearly every missed call site shows up as a type error on 1.x.